`/escalation-flagger` and `/review` are two skills in Anthropic's commercial-legal plugin that draw on the approval levels captured during the cold-start interview, the plugin's setup conversation. Approval levels record who signs off on matters needing someone more senior. The `/escalation-flagger` skill drafts the escalation ask using this matrix of approvers. The `/review` skill uses the same matrix to decide whether a flagged contract term falls within the user's own authority or belongs to somebody else.